**I left `temperature` at its default, so it should be harmless. Why does Claude Sonnet 5.6 give me a 400?**

The presence of the field is enough. Claude Sonnet 5.6 returns a 400 error when a Messages API request body contains `temperature`, `top_p` or `top_k`, default values included. Delete all three sampling parameters and steer the output through your prompt.

Your assumption does match older API versions. Before `2026-10-21`, the error appears only if you send a non-default value, or if `temperature` and `top_p` are in the same request. This change matters for code coming from Claude Sonnet 4.6, Sonnet 4.5, Sonnet 4 or Haiku 4.5.